**Q: Beginner here. My Claude agent discovers partway through a task that it needs another tool. Do I just append it to `tools`?**

That depends on the model. On a Claude model that runs the prefix check, a request that edits `tools` mid-conversation can come back with a 400 error, even on the first request after a compaction. There, add the tool in a message instead. The Claude API feature for this lets you add, remove, or turn off tools, and it is in beta. Confirm that your platform supports sending such changes in `messages`.

Editing `tools` has a second cost: a changed tool definition invalidates the prompt cache, and tools sit first in the cached prefix.